What a clinical trial forecast run may consult is settled once, at launch, by the person who starts it. The run might work from its own files alone, from outside tools the person has permitted, or from a mix of the two. The rules for how each step handles those two kinds of material are written in `reference/sources.md`, part of the Clinical Trial Forecast skill in Anthropic's anthropics/life-sciences repository on GitHub.